The RainFocus connector for Claude reaches RainFocus event data through MCP Profiles. According to the connector's Claude marketplace listing, MCP Profiles is the OAuth-secured AI agent connectivity layer within RainFocus Nexus, and it is configured through the Integration Suite. RainFocus itself is the event marketing and management platform whose attendee, session, exhibitor, and meeting data the connector opens to Claude.